Claude in Microsoft 365, the add-in for Word, Excel, PowerPoint and Outlook, supports a handoff from Outlook to Word. When a client brief arrives by email, the user can say "Open the brief in Word and start the memo from our firm template." Word launches with the attachment open and the email thread already loaded in the sidebar, so Claude knows what the sender asked for.